Reviewers in a Claude Code Migration Kit run compare two numbers for each translated file: the todos the file declares and the `TODO(port)` markers it really contains. Declaring too few counts as a review finding. The declared number sits on the file's closing line, next to a confidence of high, medium or low:

```
// PORT STATUS: confidence=[high|medium|low] todos=[N]
```

This line is the status trailer, mandated by section 6, "Per-file obligations," of the kit's `templates/RULEBOOK.md`.